**When Claude Tag helps with an incident in Slack, is the record of who approved the fix kept somewhere separate from the chat?**

According to Louis Claxton's "The AI-native SDLC playbook" (August 21, 2026), it stays in the chat. Claude Tag makes Claude a member of workplace channels under its own identity, and it was available in Slack when the playbook was published. For an incident handled that way, the playbook puts it in one line: "The channel is the audit trail: request, diagnosis, human authorization and fix all stay where the incident was handled." Someone reviewing the incident later finds four things in the same channel: what was asked, what the diagnosis was, the human authorization, and the fix itself.